The biggest client of a fashion-catalog tagging service is getting a workspace of its own. The developer opens the Claude Console, finds no option to tie the workspace to that client, and finds no button to add the client's record either.

The service offers Enterprise Frontier Safeguards (EFS) to its customers on Claude Platform, and the order of steps matters. The client's record is a user profile. The checkbox **Use this workspace exclusively for one of your customers** needs at least one user profile, so the customer's profile has to be created first.

Because **Add user profile** is missing from this developer's Console, she creates the profile with the API. She then returns to the workspace and looks for the checkbox again. If it's still missing once the profile exists, she asks the Anthropic account team.